**Connector permissions and their effect on Claude Code**

Enabling connector permissions in a Claude Enterprise organization also applies the organization-wide tool policy to Claude Code, if the organization uses it. The effect reaches all members. It can only narrow tool access in Claude Code and never widens it. Organizations where Claude Code is widely deployed should review the organization-wide tool policy, found under Organization settings > Connectors, before connector permissions are enabled.